**We removed Claude from a channel and someone invited it right back. How do we make it stick?**

Turn off the channel's switch in the Claude Tag admin settings. Open the channel's page on the **Channels** tab and turn off **Enable Claude Tag in this channel** at the top of its **General** tab. For a whole workspace, use **Enable Claude Tag in this workspace** on the workspace's page. Only an Owner or a Claude Tag admin can change these switches.

Claude then stops responding there even after a new invite. An @-mention gets a disabled notice instead of a reply, except in a Slack Connect channel, where Claude posts no notice. Organizations whose **Slack** page shows **Respond in channels** have a single switch in place of these.